**In Python I start a Claude message thread with no messages at all. Translating to .NET, can I just skip that property?**

No. In the C# SDK, `ThreadCreateParams` requires `Messages`, so an empty start passes an empty collection:

```csharp
using Anthropic.Helpers.Beta;

var thread = client.Beta.Messages.Thread(new ThreadCreateParams { ..., Messages = [] });
await thread.Send(...);
```

Replace each `...` with your own values. The `using` line matters as well: `Thread` is an extension method that lives in `Anthropic.Helpers.Beta`. The helper ships in the `Anthropic` package 13.2.0 or later and wraps message threads, a beta feature in which the Messages API stores the conversation for a short time. Apart from these C# details, it behaves as the Python helper does.